A scheduling-software vendor resells Claude to dozens of gyms and is creating a bucket on behalf of one of them. It wants that bucket to serve this gym alone. The Terraform file for Enterprise Frontier Safeguards (EFS) does this with `user_profile_id`, the customer's user profile ID, which starts with `uprof_` and which the vendor has:

```bash
AWS_REGION=us-east-1 terraform apply -var "bucket_name=<bucket name>" \
  -var "organization_id=<organization id>" -var "region=us-east-1" \
  -var "user_profile_id=<user profile ID>"
```

With the value set, the IAM roles accept only the calls Anthropic makes for that customer. Left empty, they accept calls for the whole organization, which can include the vendor's other gyms. The variable belongs on every apply, whether the vendor or the gym runs it, unless the value is written into their copy of the file. A later apply with neither stops before changing anything.